Revolut X is a plugin in the Claude marketplace, made by Revolut LTD. Its listing names four activities that a user can carry out on Revolut X: checking balances, viewing orders, analyzing markets and backtesting trading strategies. The user does all four through natural language in Claude, by writing requests in ordinary words.